Organization admin and organization billing are the two Claude Platform organization roles that extend to all workspaces automatically. An organization admin receives Workspace Admin access everywhere, which allows managing workspace settings and members. An organization billing member receives Workspace Billing access everywhere, which allows viewing workspace billing information. Inheritance is the only route to Workspace Billing, because that role cannot be assigned manually.